**The `tag_value_archived` error**

`tag_value_archived` is returned with HTTP status 400 by Update Project Tags, a method in Claude's Admin API for project tags. The tag key in question accepts any value except the archived values on its list, and the request sent one of those archived values. Only a project that already has the value can keep it, so the remedy is to use another value. The API is in beta for eligible Claude Enterprise organizations.